A background data-migration job pauses to ask which database to target. Mei's Model Context Protocol (MCP) client sends the operator's choice, then tries to read the job's new status from the reply and finds nothing there.

That empty-handed reply is the intended design of the MCP Tasks Extension in SEP-2663 (created 2026-04-27), where a server can run a `tools/call` asynchronously as a task. The write method `tasks/update` returns only an acknowledgment, with no embedded `Task` object. Mei follows it with `tasks/get`, which gives her everything the server could have returned. Embedding a `Task` in the response would bring back the non-idempotency that splitting reads from writes was meant to avoid.

The price is one extra round-trip per round of input, paid only when the task actually requires a client request. SEP-2663 is a Final, historical record, so the current specification governs.